**Our integration has to run Claude Opus 5 with thinking disabled. Is there a prompt that limits the side effects?**

One combined instruction addresses both artifacts that Claude Opus 5 occasionally shows with thinking off: tool calls written into the reply text so that they never run, and internal XML tags leaking into the response.

```text
When you use a tool, you may say a brief sentence first. If no tool can express what the user asked for, say so instead of guessing. Do not include internal or system XML tags in your response.
```

Each sentence has a job. The first permits the model to speak before a tool call. The second offers an alternative to forcing a call when no tool fits. The third is a general rule against internal tags, which works better than naming thinking tags.